With the server deployed and the settings pushed, a solutions architect wants proof that an attendee could actually join before the room fills up. The presenter runbook for Agent Battle (`HOST.md` in Anthropic's anthropics/cwc-workshops repository, for a workshop where Claude Managed Agents drive Minecraft bots) has the host do a dry run as a participant.

He uses his own laptop, off any corporate VPN, and follows steps 1-4 of the participants' `README.md`. Two signs show that the dry run worked. Setup should reach `▸ ready`, and his bot should appear in the "Connected bots" table of the admin panel, the host's web page at `/admin` on the event server. The runbook says to expect this within about 2 minutes.